**Q: Our platform team reviews every new dependency for maturity. What should I tell them about `anthropics/anthropic` on the Terraform Registry?**

**A:** Tell them that it is Anthropic's official Terraform provider and that it is in beta, so breaking changes are to be expected. The standard setup carries a version constraint in the root module:

```hcl
terraform {
  required_providers {
    anthropic = {
      source  = "anthropics/anthropic"
      version = "~> 0.3.0" # replace with the newest minor version on the Registry
    }
  }
}
```

Commit `.terraform.lock.hcl` as well. If the project doesn't use Terraform yet and the goal is managing Claude Managed Agents resources, the Anthropic CLI's `ant apply` command is the recommended route rather than the beta provider.